**`RateLimit...`, server-error and network classes: the retryable trio per SDK**

`RateLimitError`, `InternalServerError` and `APIConnectionError` are the classes for retryable Claude API failures in the Anthropic Python, TypeScript and Ruby SDKs. They stand for status 429, status 500 or higher, and a network failure. Java's equivalents are `RateLimitException`, `InternalServerException` and `AnthropicIoException`. PHP's are `RateLimitException`, `InternalServerException` and `APIConnectionException`. In C# the trio is `AnthropicRateLimitException`, `Anthropic5xxException` and `AnthropicIOException`. One caution applies to the first member everywhere: a 429 caused by a monthly spend cap is not retryable.